**The prompt-grader agreement question**

"Does the grader reward what the prompt asks for?" is the question behind prompt-grader agreement, and it applies to all four grader types in an eval of a Claude application: exact match, unit test, end-state check and LLM judge. Two common failures show what a "no" looks like. The prompt says "at least X" while the grader passes only strictly more than X, or the prompt requests an explanation while the grader looks only at the number. Either mismatch penalises models that follow instructions.